Chloe's plugin includes a check that should run before Claude Code writes a file. Sometimes it seems to do nothing and sometimes it seems slow, and she can't tell whether it was registered, what data it received, or how long it took.

The plugin-dev hook-development skill points to debug mode for troubleshooting hooks, the scripts and prompts that respond to Claude Code events. She enables it by starting Claude Code with this flag:

```bash
claude --debug
```

The skill says to look there for four things: hook registration, execution logs, input/output JSON, and timing information. Those map onto Chloe's questions. Registration tells her whether the hook was picked up, the logs and JSON show what ran and what passed in and out, and the timing shows how long it took.